**How do I share the channel I built with my teammates?**

*So I finally have an MCP server pushing our CI alerts into Claude Code, and people keep asking for it. I'd rather not walk everyone through copying files. What's the proper way to hand it out?*

Wrap the channel in a plugin and publish that plugin to a marketplace. That makes it installable with `/plugin install`.

Publishing doesn't approve it, though. A channel in your own marketplace isn't on the approved allowlist, which by default covers the channel plugins in `claude-plugins-official`, so running it still requires the `--dangerously-load-development-channels` flag. An admin can include the plugin in the organization's own `allowedChannelPlugins` list, which replaces the default Anthropic allowlist. Channels are in research preview, and Team and Enterprise organizations must explicitly enable them.